# Troubleshooting: a Claude Desktop SSH link doesn't do what was expected

An SSH link is a `claude://code/new` link whose `ssh_host` parameter names a host, and it opens Claude Desktop's page for starting a new session on that host. The cases below cover version, host, policy and prompt problems.

**The link doesn't work on one person's computer.** Check the app version. SSH links need Claude Desktop v2.110.0 or later.

**The author connects, but some colleagues can't.** Look at the `ssh_host` value. If it is an alias from the author's `~/.ssh/config`, only users who have the same entry in their own SSH config can use it. Either put the host name in the link or have each colleague add the entry.

**The link opens, but the host isn't an approved one.** Administrators can limit SSH sessions to approved hosts with the `sshHostAllowlist` key in Claude Code's managed settings. Desktop checks that allowlist when it connects, and arriving through a link gives no exemption. The host has to be permitted by the allowlist, which is a matter for the administrator.

**An `@` file mention or a leading `!` in the prefilled prompt has no special effect.** This is intended. In a prompt that the link's `q` parameter fills in, both are plain text.

**The prefilled prompt starts with `/` and nothing ran.** A leading `/` can still turn the prompt into a command, unlike `!` and `@`, but the command runs only if the user sends it.